A platform engineering manager is preparing for a planning offsite and wants to hear how a large company is adapting its internal tooling now that software agents do part of the work. She would prefer a talk by someone who leads engineering over a general overview.

One match is a Code with Claude session held in London, titled "Coding is no longer the constraint: scaling DevEx to teams and agents at Spotify." The speaker was Niklas Gustavsson, Chief Architect & VP of Engineering at Spotify. DevEx is short for developer experience, and the session covers Spotify's bets on developer experience for agents. It also describes how Spotify built Honk, its background coding agent. A recording is offered on the session's page on claude.com, so she can watch it before the offsite.